A sales assistant loses its CRM connection when a rep disconnects the account mid-conversation. The code deletes the CRM lookup from the tool list, and the model's earlier reasoning about the deal is invalidated.

On Claude API models with preserved thinking, Sonnet 5.5 and later included, each `thinking` block is checked against the set of `tools` it was produced with. A tool whose provider goes away is therefore never removed from the array.

To withdraw the CRM lookup, leave its definition in `tools` and append a `role: "system"` message containing a `tool_removal` block, placed after a user message. That block needs the beta `mid-conversation-tool-changes-2026-07-01`, the same one used by `tool_addition`. If the model calls the withdrawn tool anyway, the application answers with an ordinary "not available" error.